The message sweep in Claude Cowork is started with this suggested prompt, once connectors for the tools are in place:

```
Sweep my unread Slack DMs and mentions, Teams activity feed, and Gmail inbox from the last 24 hours. Group everything by topic, not by app. For each topic, tell me whether it needs a reply from me, needs reading, or is just FYI. Draft a reply for everything in the first bucket and keep each to three sentences or fewer.
```

It yields a topic-grouped list sorted by action, with short reply drafts.